**Three things an existing agent depends on, and their new homes**

An agent you already run has somewhere to execute, instructions and tools, and perhaps files on disk. Moving to Claude Managed Agents (beta) gives each a destination. Runtime and networking needs are met by creating an environment. The system prompt and the chosen tools are ported into an agent definition, made in Python with `client.beta.agents.create(...)`. Files it reads locally go through the Files API and are then mounted on the session under `resources`, spelled `Resources` in C# and Go.